Two programs share one Unix account on a radio station's playout server: a scheduler and a script-polishing tool. Only the second should call the Claude API, so the engineer would like to identify it by where its executable lives. There is no Kubernetes here, but the host runs SPIRE Agent, which is enough for Workload Identity Federation with SPIRE.

A SPIRE registration entry maps selectors to a SPIFFE ID, the workload's identity URI. Outside Kubernetes, the selectors are host-level. A common example is `unix:uid:1000`, which goes by user ID and would cover both programs on this server. The `unix:path` selector is also available, on one condition: the agent's unix workload attestor configuration must contain this line.

```text
discover_workload_path = true
```

The resulting SPIFFE ID goes in the `subject_prefix` of the Anthropic federation rule.